**Q: Second install of the same Claude Enterprise MCP tunnel, same routes. New connectors needed?**

Only for a server that doesn't have one yet. The count follows MCP servers, not installs: each MCP server behind the tunnel needs one custom connector in claude.ai. When you deploy another install of an existing tunnel, skip every server that already has its connector.

For a server that still lacks one, the work is split. An Owner (the Owner or Primary Owner role) adds the connector. As the engineer, you hand over three things: the connector URL, such as `https://docs.abc123.tunnel.anthropic.com/mcp`, the authentication settings to choose, and the OAuth client ID if there is one.